An application that routes one conversation through several Claude models does not always have to remove its preserved-thinking enforcement setting at a switch. The setting can remain if each model on the route takes it in combination with the `thinking` type the request uses. This works because acceptance follows the thinking type: under the `thinking-binding-controls-2026-08-01` beta header, `thinking.block_binding` is valid wherever that type permits it.